**`CalculateSumInput` and the schema it generates**

`CalculateSumInput`, a struct from Anthropic's example for the Claude Go SDK's tool runner (beta), shows how tags turn into an `input_schema`, the JSON schema of a tool's arguments. The struct maps to `"type": "object"`. Its two `int` fields become properties `a` and `b` of `"type": "integer"` with their descriptions, and both names appear under `required`.

```go
type CalculateSumInput struct {
	A int `json:"a" jsonschema:"required,description=First number"`
	B int `json:"b" jsonschema:"required,description=Second number"`
}
```

```json
{
  "name": "calculate_sum",
  "description": "Add two numbers together.",
  "input_schema": {
    "type": "object",
    "properties": {
      "a": { "type": "integer", "description": "First number" },
      "b": { "type": "integer", "description": "Second number" }
    },
    "required": ["a", "b"]
  }
}
```